A custom tool search implementation puts the search logic in the developer's hands. In the Claude API, it is a tool the developer defines, which runs its own method, such as embeddings or semantic search, and answers Claude with `tool_reference` blocks, pointers that name the tools found. It suits cases where the built-in variants, `tool_search_tool_regex_20251119` and `tool_search_tool_bm25_20251119`, don't offer the search method needed. The API turns the returned references into full tool definitions just as it does for built-in search.